# Field notes: a morning of traffic on a homework helper

A study app sends every student message to `claude-opus-5-6` through the Messages API with the web search tool attached. That stable tool connects Claude to real-time web content and returns answers with source citations. Having it attached does not mean it gets used on every message. These notes sort a morning's messages by what the tool's triggering rules lead one to expect.

| Student message | Expected handling | Reason |
|---|---|---|
| "Good morning!" | Direct answer | A greeting |
| "Why does ice float?" | Direct answer | Science fundamentals are stable |
| "Give me ideas for a short story" | Direct answer | Brainstorming |
| "Check the essay I pasted above" | Direct answer | The content is already in the conversation |
| "What is the inflation rate right now?" | Search | A current statistic |
| "Who runs this company today?" | Search | An organization's details might have changed |
| "Look up the museum's announcement" | Search | An explicit lookup request |

The dividing line is whether the answer rests on information that is current, changing or outside the training data.

For the messages that do trigger a search, the work may take more than one round. The API runs each search that Claude asks for and feeds the results back, possibly several times within the single request, and the cited response arrives when the turn ends.

The team has two adjustments available. Wording in the system prompt can make Claude quicker to search or more inclined to answer from what it knows. Setting `max_uses` on the tool entry enforces a maximum number of searches per turn.